**A denial figure that disappeared after full rollout**

While ramping up screening for a fitness chain's staff, a developer watched how often his server refused prompts. After the rollout percentage reached 100, the figure vanished from claude.ai.

This is expected with Inference hooks, which send Claude Enterprise prompts and tool calls to an AI security server for verdicts. The endpoint health area of the settings page reports five things:

- **Block rate:** denials as a share of verdicts, displayed only while the rollout percentage is under 100.
- **Endpoint status:** Healthy, Tripped, Not enforcing, or Not configured until an endpoint is saved.
- **Failures per minute:** webhook failures averaged across the last 2 minutes.
- **Circuit breaker tripped:** when the breaker, which stops enforcement after sustained server failures, last tripped, if ever.
- **Recent errors:** the latest failures.

The panel is best-effort, so clean numbers don't prove the server is healthy.